**We already export one workspace's spans to one backend, and a second team wants the same spans in their own tool. I assume two telemetry destinations can point at the same workspace?**

They can. The Claude API lets several telemetry destinations cover the same workspace, so you can register a second OpenTelemetry destination for the organization without taking the workspace away from the first. Each destination that covers the workspace receives its spans, with one condition: a destination gets them while it is enabled. If one of the two is disabled, whether by a caller or automatically by the API, that one stops receiving deliveries, and the one that remains enabled still receives the workspace's spans.